Omar teaches a coding bootcamp and publishes a Claude Code slash command for his students. He wants newcomers greeted with an explanation the first time they run it, without repeating that introduction on every later run.

The onboarding template in the marketplace-considerations reference (command-development skill, plugin-dev plugin, anthropics/claude-plugins-official) uses a marker file, a file whose presence shows that the welcome has already happened. The command's frontmatter, its YAML settings block, sets `allowed-tools: Read, Write`, and the check is:

```
if [ ! -f ".claude/command-initialized" ]; then
```

When the marker is absent, the template shows a welcome and explains what the command does. It then gives a quick start:

```
QUICK START:
1. Basic usage: /command [arg]
2. For help: /command help
3. Examples: /command examples
```

Setup notes come next. The command creates the marker and proceeds with the user's request. When the file already exists, the welcome block is skipped and normal execution runs.